**Cache old thinking or clear it? Comparing two Claude API options**

*Earlier reasoning keeps getting billed as input in our long sessions. Prompt caching and thinking block clearing both look relevant. How do they differ?*

Prompt caching keeps the reasoning and changes its price. Earlier turns, thinking included, are billed at the cache read rate, which differs by model. Hold your thinking settings constant so that the cache keeps matching.

Thinking block clearing removes the blocks from earlier turns. That has two costs: Claude no longer has that reasoning, and the cache misses from the first cleared block onward.

The second cost matters if you combine them, since a clear interrupts cache hits at that point. Caching suits sessions where later turns build on prior reasoning, and clearing suits reasoning you can afford to lose.